**`file_upload` (Claude Messages API browser toolset)**

`file_upload` is a browser toolset action in the Claude Messages API that sets the value of a file-input element to one or more files. Two conditions apply to its input. The `target` must be an element reference, typed `BrowserRefTarget`, and at least one of `paths` or `document_ids` is required to name the files. This example input, with an illustrative path, satisfies both:

```json
{
  "target": {"type": "ref", "ref": "ref_7"},
  "paths": ["/tmp/report.pdf"]
}
```